Avoiding the 400 that the Claude API returns when old advisor blocks reference an undeclared tool takes a simple pre-send pass. Whenever the advisor tool (beta, which lets an executor model consult a stronger model) is disabled for a turn, the harness goes through the message history and strips every block that meets this test:

```python
isinstance(block, dict)
and (
    (block.get("type") == "server_tool_use"
     and block.get("name") == "advisor")
    or block.get("type") == "advisor_tool_result"
)
```

Anthropic's guide to computer and browser use, dated May 13, 2026, wraps this check in an example function named `strip_orphaned_advisor_blocks(messages)`, to run ahead of each request that leaves the advisor tool out.